Marisol, a freelance web developer, has been copying helper prompts and small automation setups from a colleague's laptop into her own projects by hand, one file at a time. She works in a terminal at home and in an IDE at a client's office, and the copies keep drifting apart.

Claude Code plugins are the packaged way to get those extras. Installing a plugin adds its skills, agents, hooks, and MCP servers to Claude Code on her machine in one step. Plugins come from a marketplace, a listing that Claude Code installs from, and they can be installed for the terminal, the desktop app, an IDE, or a cloud session.

In a terminal session she can run `/plugin` to browse what her marketplaces list. Because a plugin can run hooks and MCP servers, she should read its details pane before installing.